Lorenzo Larini, CEO of IDC, said that assessing the impact of a competitor's acquisition used to cost a market intelligence professional hours of pulling reports and synthesizing findings. With Claude, he said, that person can "get a board-ready analysis in minutes, grounded in IDC's research and more than 15 billion data points." Larini explained that IDC brought its IDC Quanta platform into Claude "because that's where many of our customers already work." He was quoted in Anthropic's October 28, 2026 article.